`guest_reported` is an attribute on both of Claude Desktop's EDR (endpoint detection and response) install events. It is `false` for the failure kinds `switched_off` and `refused_host`, which Claude Desktop or its Windows VM service decides. It is `true` for every other result, including `unknown` when Claude's virtual machine never answered. A second attribute, `duration_ms`, says how long the run took in milliseconds. A failed event carries `duration_ms` only when the kind is `script_failed` or `unknown`.